A bootstrap server could deliver more Claude Desktop settings to third-party (3P) deployments from version 1.25927.0 (2026-08-04), with one condition: any key naming a local executable passes through the user consent prompt. The Bedrock additions were `inferenceBedrockProfile`, `inferenceBedrockAwsDir`, and `inferenceBedrockAwsCliPath`. Foundry gained `inferenceFoundryTenantId` and `inferenceFoundryClientId`, and Vertex gained `inferenceVertexCredentialsFile`. The rest were `inferenceCredentialHelper` with its TTL, timeout, and silent-refresh keys, `disableDeepLinkRegistration`, `microsoftAuthBroker`, and `userContentRendererUrl`.